The create endpoint for Workload Identity Federation service accounts in Anthropic's Admin API responds with the new service account, the non-human identity that federated tokens act as. Among its fields are `id`, which begins with `svac_`, `name`, `organization_role`, `created_at`, and `type`, whose value is `service_account`. An abbreviated response:

```json
{
  "id": "svac_...",
  "name": "inference-worker",
  "organization_role": "developer",
  "created_at": "...",
  "type": "service_account",
  "...": "..."
}
```